**For a PDF sent to Claude on Amazon Bedrock, I assumed the `source` field takes the file path, like `./earth.pdf`. Is that right, and what else goes in the `document` dictionary?**

In the Python example from the Claude Academy course on Claude with Amazon Bedrock, `source` holds the file's raw bytes rather than its path. The path is used only to open and read the file:

```python
with open("./earth.pdf", "rb") as f:
    file_bytes = f.read()

{
    "document": {
        "format": "pdf",
        "name": "earth",
        "source": {"bytes": file_bytes},
        "citations": {"enabled": True}
    }
}
```

The `document` dictionary has four entries here. `"format"` is set to `"pdf"`, `"name"` gives the document a name (`"earth"`), and `"source"` wraps the bytes as `{"bytes": file_bytes}`. The fourth, `"citations": {"enabled": True}`, turns on citations, the feature that has Claude report where in the PDF it found its information.